**Q: Our Zoom Windows Meeting SDK version isn't the one covered by the Zoom plugin's Virtual Method Implementation Guide. Can I still trust its method lists?**

Check them against your own headers first. The guide, part of the partner-built Zoom plugin for Claude in anthropics/knowledge-work-plugins, is written for SDK v6.7.2.26830 and warns that different SDK versions may have different required methods.

Required methods are the pure virtual ones, marked `= 0` in the interface headers. On another version, the guide says to list them for the auth and meeting service headers:

```bash
grep "= 0" SDK/x64/h/auth_service_interface.h
grep "= 0" SDK/x64/h/meeting_service_interface.h
```

Then compare the output with the guide's lists to identify methods that are new in your version or that have been removed from it.